The `hello-mcp` container, a sample for testing MCP tunnels on Claude Platform (research preview), runs on `python:3.13-slim`. It mounts ConfigMap `hello-mcp-src` at `/app`, installs the `mcp` package when it starts, and launches `hello_server.py`, a Python server with a single tool called `hello`:

```python
from mcp.server import MCPServer

mcp = MCPServer("hello-server")


@mcp.tool()
def hello(name: str = "world") -> str:
    """Say hello to someone."""
    return f"Hello, {name}!"


if __name__ == "__main__":
    mcp.run(transport="streamable-http", host="0.0.0.0", port=9000, stateless_http=True)
```